**Did it start at all, and what is it listening for?**

Yusuf, a computer science student, wrote a Claude Code mod that should react to tool calls, but nothing seems to happen. He can't tell whether Claude Code never picked up his code or picked it up and isn't handling the event he expects.

The Claude Code debug log settles both questions. After starting with `--debug` or `--debug-file <path>`, a mod that loaded has a line that names it and lists the events it handles:

```text
hooks module first-mod@inline loaded (worker, environment 2, tier user); events: session.start,tool.call,command.run,ui.render
```

Yusuf looks for this line with his mod's name. Finding it confirms the module loaded, and he then reads the list after `events:` to check that `tool.call` is among them. Since the log also has a line for each module Claude Code refuses, a refusal would be recorded there too.